**Q: Am I right that the ad-manager skill assumes most owners won't have their ad account connected to Claude?**

Yes. The ad-manager skill in Anthropic's Small Business plugin states that most owners will not have an ad connector, meaning a direct link between Claude and their ad account. Those owners work from a CSV file exported from their ads platform instead. For that reason the skill's gotchas file lists "treating the CSV path as a downgrade" as a failure mode to avoid. Its argument is about who the users are: "If the export path feels like an apology, the skill is broken for the majority of the people using it."